**Troubleshooting: the Claude Code status line is configured but blank**

The status line is the customizable bar at the bottom of Claude Code that runs a shell command from the `statusLine` setting and shows what that command prints. Two common reasons for an empty bar are an untrusted folder and a failing script.

*Cause 1: workspace trust has not been accepted.* Because `statusLine` executes a shell command, Claude Code applies the same workspace trust rule that it applies to hooks in settings files. The bar stays empty until you accept the workspace trust dialog. Accepting it for the folder itself works, and so does accepting it for a parent directory whose trust extends to that folder.

To check for this cause, start Claude Code with `claude --debug` and look for this log message:

```text
Status line command skipped: workspace trust not accepted
```

If it is there, restart Claude Code and accept the trust dialog.

*Cause 2: the script fails or prints nothing.* Claude Code shows the script's output only once the script has exited with code 0. A non-zero exit code blanks the status line, and a script that produces no output blanks it as well.

To check for this cause, run the script outside Claude Code and feed it mock session JSON on stdin:

```bash
echo '{"model":{"display_name":"Opus"},"workspace":{"current_dir":"/home/user/project"},"context_window":{"used_percentage":25},"session_id":"test-session-abc"}' | ./statusline.sh
echo "exit code: $?"
```

You want visible text followed by `exit code: 0`. This independent test with mock input is best done before the script is configured as the status line, so that errors and hangs surface in your shell first.